**Inference hooks**

Inference hooks send every prompt from Claude chat, Cowork and Claude Code to a server for an allow-or-deny decision before Claude answers. That server is operated by the organization's security team or by their vendor. In a Claude Enterprise rollout, inference hooks act as a pre-answer gate: content that shouldn't reach Claude at all is blocked at the door rather than governed afterward by retention, the setting for how long conversation content is kept. The help center's Inference hooks overview covers who can turn them on.